A Claude Managed Agents (beta) session outlives the outcomes it runs. An outcome is a goal with a rubric, sent as `user.define_outcome`, and it ends with a terminal result: `satisfied`, `max_iterations_reached`, `failed` or `interrupted`. After that the session is reusable in two ways. The client can carry on conversationally with `user.message`, or it can define a further outcome. History is retained across chained outcomes, so earlier work remains part of the session when the later goal begins.